**Worked example: a student asks what the university can do with a Claude for Education account**

Priya uses Claude through her university's Claude for Education partnership. She has held conversations with Claude and uploaded lecture notes, and she wants to understand what control the university has.

*Was she told any of this?* Yes. Information about data access and control for a Claude for Education account is shared with the user at account setup.

*Who could obtain her data?* The Primary Owner, whom the university designates to manage the account, can request access to user data through data exports. An export may include Priya's conversations with Claude, her uploaded files, and her usage patterns.

*Are exports already on?* Not by default. Claude for Education starts with Primary Owner Data Exports, Audit Log, and Thumbs Feedback disabled. Exports become available only if the Primary Owner requests them from Anthropic support and has them enabled. The default alone does not tell Priya her university's current setting, since the Primary Owner may have made that request.

*Could she lose the account?* A Primary Owner can remove her access to the Claude for Education account if necessary.

*Where does she ask follow-up questions?* Anthropic encourages users to bring questions about a Claude for Education plan account to their university's administrator(s), so Priya writes to hers.